Claude Models on Google Cloud exists in two forms, labeled "Anthropic managed" and "Google managed", and citations are supported in both. Citations let Claude answer questions about a supplied document while returning the exact passages behind its claims, so that answers can be verified. For each Google Cloud form, the feature is offered through the Messages API with the status Available, and the model coverage is all models.